Adobe for Claude, an Adobe plugin listed in the Claude marketplace, counts creating and customizing designs among its key capabilities. It finds templates for marketing materials, proposals, invitations, and more. The user can personalize the text, replace and resize images, and change colors. A live editor is available for refining designs.